Explanatory Output Style, a plugin in the Claude marketplace, has Claude provide 2-3 key educational points about the user's codebase while it writes code. The aim is that the user learns about the codebase in the course of completing tasks. This comes with a cost that the plugin's listing points out: token usage goes up, because the instructional output is added on top of Claude's normal responses.